The first content type for interfaces served over the Model Context Protocol (MCP) was picked for being supported everywhere, well understood and enough for most use cases observed so far. It could be secured with a standard iframe sandbox, the simplest security model, and turned into a screenshot or preview with a tool such as html2canvas. It also gave later extensions a clear baseline. That format is HTML, and SEP-1865 (created 2025-11-21, a Final historical record) accordingly made the minimum viable version of MCP Apps HTML-only, using `text/html;profile=mcp-app`.